A store of customer facts that remains queryable at scale, allows deterministic behavior on specific attributes, and joins to user data already held is what a company's existing database offers a commerce agent. Flat markdown profiles are adequate only while they are small and read by the agent alone, a stage that most production agents move past. Anthropic's guide to the anatomy of effective commerce agents therefore places long-term memory in the company's own systems and not in the model, describing it as something the team builds for storing, writing and reading facts.